While reading a sample notification for her garden-design assistant, a developer notices the same session identifier printed twice, once as `data.id` and once as `data.session_id`. She picks the shorter name for her new handler and wonders whether the choice matters.

It does matter. In Claude Managed Agents webhook payloads, `data.id` is deprecated. The way to fetch a resource is the ID field named for that resource: `data.session_id` for a session event, and `data.vault_credential_id` for a `vault_credential.refresh_failed` event. Her handler, written with the Python SDK, should read the named field in each branch:

```python
data = event.data
match data.type:
    case "session.status_idled":
        session = client.beta.sessions.retrieve(data.session_id)
        notify_user(session)
    case "vault_credential.refresh_failed":
        alert_oncall(data.vault_credential_id)
```

`event` is what `client.beta.webhooks.unwrap()` returns. The deprecation applies to the `id` inside `data`. The top-level `id` is a different field, the event ID used for deduplicating retries.